**Can I limit how long an open Claude window blocks an update?**

*People walk away with Claude Desktop in front on screen, and downloaded updates sit there. Can I shorten that?*

Set `autoUpdaterIdleRestartHours` ("Auto-update hold while Claude is in front"), an integer from 1 to 72 available since version 18.57950.0. It is the number of hours after download that a Claude window in front can hold back an update on an idle device. Unset, the hold lasts until the update force-installs.

A value of 1 means the update applies once the device is idle, and 8 means after about 7 hours. A number higher than `autoUpdaterEnforcementHours`, the key that sets the force-install window, has no effect.